**Which version and beta headers go with the Claude Tag bundle targets request?**

List Bundle Targets, `GET /v1/organizations/claude_tag/bundles/{bundle_id}/targets`, is a beta endpoint of the Claude API that lists the organization-owned Slack channels and workspaces a Bundle is attached to. It accepts two headers, both marked optional: `anthropic-version`, which is a string, and `anthropic-beta`, which is an array of `AnthropicBeta` values. Anthropic's example request sets them like this:

```
anthropic-version: 2026-10-21
anthropic-beta: experimental-claude-tag-2026-10-21
```

That same example also authenticates with an `Authorization: Bearer $ANTHROPIC_API_KEY` header, so copying all three gives you a request matching the example.